**Q: A colleague told me that for a small shop, certifications matter more than any other field in the grant-rfp-writer profile. Is that really the skill's view?**

Yes, your colleague has it right. The grant-rfp-writer skill in Anthropic's Small Business plugin states that "Certifications are the highest-leverage field in the profile." It means set-aside certifications such as 8(a), HUBZone, WOSB or EDWOSB, SDVOSB, minority-owned, and state and local equivalents. The skill gives two reasons for ranking them first. Certifications cut the eligible universe down to something a small organization can actually compete in. The skill also holds that set-aside solicitations are where the realistic wins are found.